# Questions and Answers: Running Skill Scripts in Claude Code and in Chat

*Can a custom skill include code, and where does it go?*
Yes. Claude can run scripts while following a skill. They belong in a `scripts/` folder next to `SKILL.md`, the skill's instruction file. Inside a plugin, such a path looks like `my-plugin/skills/render-chart/scripts/render.py`.

*Is a particular language required?*
No. The limit is what exists where the skill runs: the languages installed on your machine for Claude Code, and those supplied by the code-execution environment for chat on claude.ai.

*How does chat on claude.ai get the script?*
The skill's folder is copied in full into the code execution sandbox, and the scripts travel with it. For this reason, `SKILL.md` should also keep the path readable relative to itself, for example `scripts/render.py`.

*Why does Claude Code need permission to run the script?*
Running a script there is a Bash tool call, and it needs your approval.

*What changes when I test with `claude -p`?*
That mode has no way to stop and ask, so you allow the script on the command line, giving its absolute path:

```bash
--allowedTools "Bash(python3 /path/to/my-plugin/skills/render-chart/scripts/render.py *)"
```

*Could I save typing with a wildcard in front of the path?*
Doing so would approve more than you intend. `Bash()` rules match the entire command line, and Claude invokes the script by its absolute path. A rule that spells out the exact path therefore approves that script alone.